# Pairing session: reading a TypeScript agent that uses a browser and a desktop

Noor and Felix are looking at an agent built on the beta browser and computer toolsets in Anthropic's TypeScript SDK. `MyBrowser` and `MyDesktop` are the team's driver classes, and `client`, `backend`, `display`, `urlPolicy`, and `confirm` are defined elsewhere.

```typescript
const browser = new MyBrowser(backend, { urlPolicy });
const desktop = new MyDesktop(display, { confirm });
try {
  const runner = client.beta.messages.toolRunner({
    model: "claude-opus-5-6",
    max_tokens: 1024,
    tools: [browser, desktop],
    messages: [
      { role: "user", content: "Copy the heading on example.com into the open text editor." }
    ],
    stream: true,
    runToolsEagerly: true
  });
  for await (const stream of runner) {
    console.log(await stream.finalMessage());
  }
} finally {
  await Promise.all([browser.close(), desktop.close()]);
}
```

**Felix:** I expected two requests, one for the webpage and one for the editor.

**Noor:** One is enough. Both instances sit in `tools`, so Claude Opus 5.6 can use either during the task.

**Felix:** What decides which instance gets a call?

**Noor:** The call's `toolset_name`. It's `browser` or `computer`, and the tool runner, which runs the loop for us, sends the call to the matching instance.

**Felix:** Does `runToolsEagerly` make several browser calls run together?

**Noor:** No. It lets a call start before the response has ended. Calls on one toolset still run one at a time, and no setting disables that.

**Felix:** And the `for await` part?

**Noor:** The runner gives us a stream for each response, and `await stream.finalMessage()` gets the finished message.

**Felix:** Why put the closing in `finally`?

**Noor:** So the browser and the desktop both get closed even if the loop throws. `Promise.all` waits for the two `close()` calls.